**Three states of a field: filling in requests with the Rust SDK for Claude**

A nullable field in a Claude API request can carry a value, carry `null`, or be missing altogether. Rust's `Option` has only two states, so Anthropic's Rust SDK (in beta) asks the programmer to say what `None` should mean.

Values reach a request through methods. Writing a struct literal for an SDK type fails to compile. A type that needs several required fields is started with `builder()` and finished with `build()`, and every optional field has a setter that bears the field's name:

```rust
let params = params.system("Be brief.");
```

When the value for a nullable field sits in an `Option`, import `anthropic::OptionExt` and convert it before passing it to the setter.

| Argument to the setter | Request when the value is `None` |
|---|---|
| `value.or_unset()` | The field is omitted |
| `value.or_null()` | The field is sent as `null` |

The distinction matters most for fields whose value has been stored. Consider an edit form where a blank input becomes `None`. With `.or_null()`, each blank input sends `null`, which often erases what was saved. If a blank input means "I have nothing to say about this field", `.or_unset()` is the correct conversion.

A method on the params also carries the workspace. An API key that isn't scoped to one workspace needs `.workspace_id("wrkspc_...")` on the params of each request, unless the client was built to send the workspace as a default header:

```rust
let client = anthropic::ClientBuilder::from_env()
    .default_header("anthropic-workspace-id", id)
    .build()?;
```

That header has one limit: the Admin API refuses it.